During an incident, site reliability engineer Owen needs a quick answer from his terminal: which workspaces does this service account belong to? There is no time to write a program.

A single curl command against the Claude API's beta endpoint List Workspaces For Service Account does the job. Owen sets `SERVICE_ACCOUNT_ID` to the account's ID and runs:

```bash
curl https://api.anthropic.com/v1/organizations/service_accounts/$SERVICE_ACCOUNT_ID/workspaces \
    -H 'anthropic-version: 2026-10-21' \
    -H "Authorization: Bearer $ANTHROPIC_API_KEY"
```

The variable name can mislead. Whatever goes after `Bearer` must be an OAuth access token with the `org:admin` scope, because this endpoint does not accept Admin API keys. Owen can get such a token from `ant auth login --scope org:admin` or from a workload identity federation rule. The response lists the memberships in `data`, each with the account's `workspace_role`.